Going through the file edits from Claude's most recent turn in Claude Code, with a single diff shown at each step, is what one mod in the anthropics/claude-code-playground repository is for. Mods there are plugins with a hooks module, shared as-is rather than as recommendations. The one that handles this diff-by-diff walk through the last turn is named `replay-theater`.